**Why the team default seems to be ignored**

Marcus administers developer tooling for a logistics company. He set `CLAUDE_CODE_SUBAGENT_EFFORT` so that helper agents in Claude Code would share a default level, yet one helper started by another helper runs at a different level.

Claude Code follows a fixed order for a subagent that has no `effort` field and received no `effort` parameter. It uses the first of these that applies:

1. The level in `CLAUDE_CODE_EFFORT_LEVEL`, if set
2. The `effort` set for the subagent that spawned it, or a level set only for the current turn, such as a skill's `effort`
3. The level in `CLAUDE_CODE_SUBAGENT_EFFORT`, if set

Marcus's variable comes last, so he should check whether the spawning subagent has an `effort` set, whether a skill set a level for the turn, and whether `CLAUDE_CODE_EFFORT_LEVEL` is set. This order doesn't cover forks, forked skills, or teammates in agent teams.